To recognize a browser action in Anthropic's beta Messages API (`/v1/messages`), look for a `"tool_use"` block whose `toolset_name` is `"browser"`. The block's `name` tells which action it is, `input` carries the arguments specific to that action, `id` is a string, and `caller` (a `BetaToolUseCaller`) may or may not be present. Blocks of this kind, including those named `"left_click"`, `"find"` and `"read_network"`, are the members of the union called `BetaBrowserToolUseBlock`.

```json
{
  "type": "tool_use",
  "id": "example_id_2",
  "name": "read_network",
  "toolset_name": "browser",
  "input": {}
}
```